A long-running service that calls Claude Platform on AWS with a generated, time-limited bearer token will eventually hold an expired credential, because such tokens live no longer than 12 hours. The Anthropic SDK's beta client for the platform won't fetch a replacement on its own. The service has to produce a fresh token and build a new client around it. This manual renewal applies to short-term API keys, the tokens generated from AWS credentials.